**Reaching a server you already operate**

Suppose an MCP server is already up on an internal network and an agent on Claude Platform should be able to use it. The server can stay where it is, and your team keeps running it. The missing piece is a path for traffic to reach it, and that path is what an MCP tunnel (research preview) supplies. With no server running, the tunnel has nothing to route to.